**Q: Reviewing a teammate's Claude API pull request. Their tool entry has only a name and a parameter schema, nested inside a message. What should I flag?**

Flag two things. Client tools, the ones your own code runs, belong in `tools`, a top-level parameter of the Messages API request, and not inside `messages`. The entry is also missing a field, because each definition includes three:

- `name`: the tool's name, which must match `^[a-zA-Z0-9_-]{1,128}$`. That allows 1 to 128 letters, digits, underscores or hyphens.
- `description`: detailed plain text on what the tool does, when it should be used and how it behaves.
- `input_schema`: a JSON Schema object that defines the parameters the tool expects.

Ask your teammate to move the entry into `tools` and write the `description`.